Expertise-dependent but process-driven work is one of the pilot categories in Anthropic's Claude Cowork deployment guide, and the guide says it pays back the most. Examples are business reviews, specialized recruiting screens and product briefs. Only a team's best people do this work well today, because they have internalized a process nobody wrote down. Once that process is encoded in a Claude Cowork skill, everyone on the team inherits it.